Before signing off a report on how Claude is configured in Slack, an administrator can ask five questions. Could a channel shared across Enterprise Grid workspaces behave differently from the response? Are any Grid workspaces unlisted? Are any channels unlisted? Are any Bundles, the named sets of access such as connectors and repositories, unlisted? Is a Bundle attached to something its targets can't show, given that they cover only channels and workspaces? Each question matches one gap of an audit through the Claude Tag API, a beta for Claude Enterprise organizations only.